# Worked example: an outdoor dinner in Paris, traced through two API responses

A Claude Cookbook example gave Claude Sonnet 5.5 (`claude-sonnet-5-5`) a mock `weather` tool and set `thinking={"type": "adaptive", "display": "summarized"}` with effort `xhigh`. The user was hosting an outdoor dinner in Paris that evening and asked whether to move it indoors.

**First response.** The Messages API returned `stop_reason` `tool_use`, the value that means Claude is asking the application to run a tool. Three content blocks came back, in this order:

1. A `thinking` block with a signature, summarized as "I need to check the weather in Paris, so I'll call the weather tool for that."
2. A `text` block telling the user what it would check, such as rain, temperature and wind.
3. A `tool_use` block for `weather` with input `{'location': 'Paris, France'}`.

**Tool execution.** The mock function answered `{'temperature': 65, 'condition': 'Rainy'}`, and the application sent that back in a follow-up request.

**Second response.** Before writing its answer, Claude Sonnet 5.5 produced another signed thinking block. Reasoning that happens after a tool result has been read is called interleaved thinking, and on this model it needs no beta header. The summary remarked that the data was sparse: 65°F and rainy, with no forecast details or timing.

That observation carried into the final text, which recommended moving the dinner indoors and included a part titled "What I couldn't check", listing the missing hourly forecast, rain chances, wind and timing. This response had `stop_reason` `end_turn`, so the application had no more tools to run and its tool loop finished.